Copying a setup checklist from one environment to another, an engineer at a crop-forecasting company gets stuck. The checklist says to cap monthly cost for the account's built-in starting area, but the new deployment runs on Claude Models on Google Cloud (Anthropic managed), and the step can't be completed.

That built-in area is the default workspace, which every organization has and which can't be renamed, archived, or deleted. The cap is a workspace spend limit, a ceiling on a workspace's monthly spending. Spend limits are not available for the default workspace on Claude Models on Google Cloud (Anthropic managed). The same is true on Claude Platform on AWS, so moving to that platform wouldn't change the result.

The checklist should mark this step as unavailable for the default workspace on both cloud platforms, and the cost plan there shouldn't depend on it.